Computing proofs on your own side is possible with the beta Access Transparency transparency log, because it follows the tlog-tiles format and serves its hashes directly. A tlog-tiles client downloads `application/octet-stream` bodies, cuts them into 32-byte pieces that are each one SHA-256 hash, and derives the proofs from those pieces. Such a body is a hash tile, and the Compliance API serves it at `GET /v1/compliance/transparency_log/tile/{level}/{index}`.